`trustBootstrapDelivery` became the new name of the key `trustBootstrapLocalExec` in Claude Desktop v1.26832.0, released on 2026-08-06, for third-party (3P) deployments. The rename reflected a wider scope: the key now covers sign-in targets as well as helper scripts and connectors. Existing profiles that use the previous name continue to work.